`anthropic.BetaCompactionConfigUnionParam{}` is the argument passed to `CompactBeforeNextTurn` on the beta tool runner in the Claude API's Go SDK. The call replaces the run's conversation history with a summary:

```go
runner.CompactBeforeNextTurn(anthropic.BetaCompactionConfigUnionParam{})
```

The feature has one requirement in the request: `anthropic.AnthropicBetaCompact2026_09_04` has to be listed in `Betas`. Here `runner` is the tool runner, the helper that automates the tool use loop.